An astronomy club's website runs three agents on three models: Claude Haiku 5.5 for quick sky questions, Claude Sonnet 5 for trip planning and Claude Fable 5.1 for long articles. The maintainer wants to tell each running session about tonight's cloud cover as background context, and needs to know which agents can take it.

The mechanism in Claude Managed Agents (beta) is the `system.message` event, which appends system-level context for the current turn and later ones. It is supported on Claude Fable 5, 5.1 and 5.2, Claude Mythos 5, 5.1 and 5.2, Claude Opus 4.8 and later, Claude Sonnet 5.5 and later, and Claude Haiku 5.5. Claude Sonnet 5 does not support it. The sky-questions and article agents therefore qualify, while the trip planner would need a supported primary model such as Claude Sonnet 5.5, because the check looks at the agent's primary model only.